Priya had spent two months connecting her small scheduling app to Claude, and her remaining question was how to get it in front of Claude's users and find out whether anyone used it. Anthropic's announcement of September 25, 2026, titled "Build plugins for Claude", answers that. It introduced a new developer portal, the directory submission portal, which covers three stages. A developer submits a plugin to the Claude directory through it, follows the plugin's progress through review, and sees usage analytics after the plugin goes live. A plugin is a package of MCP connectors, Agent Skills, or both. Anthropic's stated reason for the portal is that millions of people connect Claude to their apps, work tools and data every day, and it wants developers to reach them more easily.